**Got a 413 from the Claude API. Is there one global size limit I should code against?**

No, the ceiling depends on the endpoint. A 413 `request_too_large` error means the request contained more bytes than the maximum allowed. The first-party Claude API enforces these maximums:

| Endpoint type | Maximum request size |
| --- | --- |
| Messages API | 128 MB |
| Token Counting API | 128 MB |
| Batch API | 256 MB |
| Files API | 500 MB |

Compare your request's byte size with the row for the endpoint you called, and reduce it to fit. These figures are for the first-party API, where Cloudflare returns the 413 before the request reaches the API servers.